If a Claude apps gateway fails boot after new contracted rates were added to `gateway.yaml`, one possible cause is a model priced twice on a single upstream. The strings don't have to be identical to collide. A row for `us.anthropic.claude-sonnet-4-6` beside a row for `claude-sonnet-4-6` is a duplicate, since both are spellings of one built-in model. The rows to check for this are those under `pricing.overrides`.